**Repository search in Claude Tag admin settings**

Repository search in Claude Tag admin settings was improved in two ways by the Claude Code 2.1.302 release (October 16, 2026). It was extended to cover up to 100 connected GitHub accounts. It also began finding private repositories past the first 5,000 of a GitHub App install.